Adaptive thinking lets a Claude model reply to a short turn without emitting any `thinking` block. Claude Fable 5.1 often does this at its default effort. The behavior matters when testing preserved thinking on the Claude API, where replayed thinking blocks are checked against the conversation that produced them. A test slice, meaning the captured conversations to be replayed, may hold no thinking anywhere if it is made of short exchanges, and then it gives the check nothing to examine.